Children using a bedtime-story app fidget while chapters trickle onto the screen. The app's maker likes Claude Fable 5.2, is also trying Claude Mythos 5.2, and wants to know where either can write faster.

Both models support fast mode, which runs the same model at up to 2.5x higher output tokens per second for a premium price. Through the Messages API it is available for them on the Claude API, on Claude Models on Google Cloud (Anthropic managed), on Claude Models on Google Cloud (Google managed), and on Microsoft Foundry (hosted on Anthropic). Neither model is listed for fast mode in Managed Agents on any platform, or on Microsoft Foundry (hosted on Azure). Foundry uses a deployment of a `-fast` model, such as `claude-fable-5-2-fast`, without `speed`. On the Claude API, the Python SDK call is:

```python
response = anthropic.Anthropic().messages.create(
    model="claude-fable-5-2",
    max_tokens=4096,
    speed="fast",
    messages=[{"role": "user", "content": "Tell a story about a sleepy lighthouse"}],
)
```